**A planning problem with many moving parts**

Each quarter, Hannah reworks the delivery plan for a furniture manufacturer. Supplier delays, warehouse space and shipping windows all affect one another, and a plan that overlooks one link falls apart within days. She wants AI help with the hardest thinking, and she can wait a little for an answer.

Claude Opus fits this job. Among Claude's three model families, Opus, Sonnet and Haiku, it delivers the highest level of intelligence. It is designed for complex scenarios that call for sophisticated reasoning and planning, which describes Hannah's tangle of dependencies.

The extra intelligence comes with a trade-off. Claude Opus has moderate latency, meaning the wait for a response, and a higher cost. Hannah pays more and waits longer than she would for a faster model, which she can accept for a plan that she builds four times a year.